**Q: My code loops over `sources` in the Claude Tag channel update response and breaks on `instructions`. What's different about it?**

`sources.instructions` is an array, while the other entries are single objects. In the example response for the Claude API's beta Update Slack Channel endpoint (`POST /v1/organizations/claude_tag/slack_channels/{id}`), `sources` has one entry for each setting: `enabled`, `environment_id`, `guest_policy`, `instructions`, `model` and `reply_mode`. This excerpt shows both shapes:

```json
"instructions": [
  {
    "slack_channel_id": "slack_channel_id",
    "type": "slack_channel"
  }
],
"model": {
  "slack_channel_id": "slack_channel_id",
  "type": "slack_channel"
}
```

The objects inside the array have the same two fields, `slack_channel_id` and `type`, as the single entries. Handle `instructions` as a list and the other five as individual objects.